**Is handing coding subtasks to Claude Haiku 5.5 a free 30% discount?**

It wasn't free in Anthropic's test. On an internal coding benchmark run on Claude Managed Agents, Claude Opus 5.5 at `medium` effort was given Claude Haiku 5.5 subagents and a short delegation prompt. Cost per attempt dropped 32%, but the pass rate also dropped by about 4 percentage points (95% interval 1.3 to 7.1). A mix of `low` and `medium` effort with no subagents would give about the same result at that cost. The Haiku 5.5 subagents were thus an alternative to lowering effort rather than an improvement on it, so compare them with lower effort first.